**Ported my old completions script to Messages, still getting 404s. Is the Python SDK broken?**

I upgraded the `anthropic` Python SDK to 1.x, rewrote `client.completions.create()` as `client.messages.create()`, and kept `model="claude-2.1"`.

**Answer:** Look at the model ID. Code written for the Text Completions API usually pins a retired model, `claude-2.x` or `claude-instant-*`, and those return a 404 whichever SDK version you run. Keep your model if it is still served; otherwise switch to one that is:

```python
message = client.messages.create(
    model="claude-opus-5-6",
    max_tokens=256,
    messages=[{"role": "user", "content": "Why is the sky blue?"}],
)
```

That gets the code running. Your prompts date from the completions era, so validate them against `claude-opus-5-6` as well.